One of the roles on a customer-held Enterprise Frontier Safeguards (EFS) S3 bucket can put objects in but can neither read nor delete them. Anthropic uses it to store retained data, so it holds `s3:PutObject`, `s3:AbortMultipartUpload` and `s3:ListMultipartUploadParts` for `slab/` and `media/` and for the same folders under `safeguards-data/`. It may also call `kms:GenerateDataKey` and `kms:Decrypt` on the bucket's KMS key, provided the call goes through Amazon S3. This is the ingest role, named `anthropic-efs-${RoleDigest}-ingest` in the CloudFormation template, where RoleDigest is the stack's 20-character value.